Members of a running-coach app occasionally see "Something went wrong" where a training plan should be. The trail shows a refusal from `claude-opus-5-5`, a retry on `claude-opus-4-8` carrying the refusal's credit token, and then a 400 error that the app passes straight to the screen.

The app is using fallback credit (beta, header `fallback-credit-2026-07-01`), which bills such a retry at cache read prices. Most retries redeem the token on the first attempt, which is why the failure is uncommon. When the Claude API does reject one with a 400 error, the application should send a simpler retry so that the runner still gets an answer.

The order is: continue the partial response with the token, resend the original request with the token, then resend it with no token. That final step bills the normal price and is skipped when server tools have run.